A developer making a name-tag overlay for a sales team's video feeds wants the tag to sit in the right spot, but she isn't sure what her position numbers are measured against. She is using Camera Mode in the Zoom Apps SDK Layers API, which draws an overlay on the user's own camera feed.

According to the Layers API reference in the zoom-apps-sdk skill of the Zoom plugin (anthropics/knowledge-work-plugins), Camera Mode coordinates are raw pixels relative to the `renderTarget` dimensions. The default `renderTarget` is 1280×720, and it is configurable, so she reads the actual size from the object that `zoomSdk.config()` returns:

```javascript
const config = await zoomSdk.config({ /* ... */ });
const rtWidth = config.media.renderTarget.width;   // e.g. 1280
const rtHeight = config.media.renderTarget.height;  // e.g. 720
```

The origin is the top-left corner (0, 0), with x increasing rightward and y increasing downward, so she can position the tag from these two values.